**`option.WithAPIKey` in the Go SDK for API version `2026-10-21`**

`option.WithAPIKey` passes a Claude API key to the Anthropic Go SDK, which sends it as `Authorization: Bearer <key>` in the release for API version `2026-10-21`. The move also covers `ANTHROPIC_API_KEY` and, for AWS, `APIKey` in `aws.ClientConfig` or `ANTHROPIC_AWS_API_KEY`. It leaves out `APIKey` in `foundry.ClientConfig` (or `ANTHROPIC_FOUNDRY_API_KEY`), which still uses `X-Api-Key`, and `APIKey` in `bedrock.MantleClientConfig`, already a bearer token.